**Q: Zoom Video SDK, bring-your-own S3 storage: where do I turn it on, and where do the files land?**

BYOS (Bring Your Own Storage), the Zoom Video SDK feature that saves cloud recordings directly to your Amazon S3 bucket, is set up at Developer Portal → Account Settings → General → Communications Content Storage Location. That location comes from the `build-zoom-video-sdk-app` skill in the partner-built Zoom plugin (anthropics/knowledge-work-plugins), which also gives the S3 path structure for recordings. The path starts with the bucket name, continues through `cmr/byos`, then the date segments and a GUID, and ends in `cmr_byos`:

```
Buckets/{bucketName}/cmr/byos/{YYYY}/{MM}/{DD}/{GUID}/cmr_byos/
```